**Q: Both have AWS behind them, so can I follow the same setup for Claude Managed Agents on Amazon Bedrock as on Claude Platform on AWS?**

Treat them as separate offerings. Through Amazon Bedrock, AWS is the operator of the Claude Managed Agents service. The agent's built-in tools execute in your own AWS account or on your own machine, and AWS's documentation is what you follow to set that up. Through Claude Platform on AWS, Anthropic operates the service, and that platform has its own guide describing what differs there. For example, a self-hosted worker on Claude Platform on AWS authenticates with the platform's credentials instead of an environment key. Claude Managed Agents is in beta on both.